Some meeting summaries from a note-taking product on the Claude API end mid-sentence during testing. The developer's grader marks them wrong for missing the action items. Her first workaround is to delete those rows by hand, which hides how often the problem occurs.

Neither approach reports the run accurately. In an eval, every result row that produced output should carry `stop_reason`, the value indicating why the response ended. When the response hit `max_tokens`, the output limit on the request, the row should also carry `status: truncated`.

With that marker in place, a clipped summary is counted and shown in the results, but it is not averaged in as a wrong answer. The developer can see how many summaries were cut off, while the average no longer treats them as the model omitting action items.